**Sessions stopped starting on our self-hosted runner after we enabled Anthropic-managed git. How can I tell if that's the cause?**

Open the runner's log and search for a git error that mentions an `api.anthropic.com` address with `/git_proxy/` in it. That error is the sign to look for. A Claude Code self-hosted runner launched with `--use-anthropic-git-proxy` hands git over to Anthropic, and Anthropic makes a separate decision for each session about whether to serve it. If Anthropic doesn't serve a session's git, that session fails to start. Self-hosted environments are in public beta on Team and Enterprise plans. Once you've found the `/git_proxy/` error, the session's other log lines narrow down the specific reason.